`IMeetingRecordingController::StartRawRecording()` is the Zoom Meeting SDK call that starts raw recording in the Zoom plugin's Meeting SDK Bot (Linux) guide. After joining, the bot first calls `CanStartRawRecording()`, then starts the recording and subscribes to raw audio and video. It either writes the PCM audio and YUV video data or forwards it to an AI pipeline:

```text
Meeting SDK Linux bot
  -> join with retry
  -> CanStartRawRecording()
  -> StartRawRecording()
  -> subscribe raw audio/video
  -> write PCM/YUV or forward to AI pipeline
```